Large enterprises, regulated ones above all, face two limits at once: a review queue that must not pile up, and code that must not ship under-reviewed. Claude Academy's "The AI-native SDLC playbook" (SDLC means software development lifecycle) is written for that setting. Authority over coding practice alone is not enough for its plays, which presume the power to change planning, review, testing, and deployment as well.